**Q: I've always used RSA keys in Azure Key Vault. Is that the best choice for a new Claude CMEK key?**

RSA works, but for every new customer-managed encryption key (CMEK) Anthropic strongly recommends hardware-protected 256-bit AES. In the Azure CLI that type is `--kty oct-HSM`, and it requires a Premium vault. The supported options are:

| Key type | `--kty` value | Size | Vault `sku` |
| --- | --- | --- | --- |
| AES, hardware-protected | `oct-HSM` | 256-bit | Premium |
| RSA, hardware-protected | `RSA-HSM` | 3072-bit or larger | Premium |
| RSA, software-protected | `RSA` | 3072-bit or larger | Standard or Premium |

A Standard vault supports only software-protected `RSA` keys. If you want AES or `RSA-HSM`, the vault's `sku` must be `"premium"`.